**Can a Java service on EC2 discover its region for Claude Platform on AWS by itself, or do I have to hardcode it?**

It can discover it, provided you call `AwsBackend.fromEnv()`. `AwsBackend` is the Java SDK's entry point for Claude Platform on AWS, and that method is the only situation in which the Java SDK reads the region from the environment.

`AwsBackend.fromEnv()` relies on the default AWS Region provider chain. Besides the environment, that chain checks your AWS config file and EC2 instance metadata, which is what helps on an EC2 instance.

If you skip `fromEnv()`, exporting `AWS_REGION` has no effect on the Java client, so set the region explicitly with `.region()`. No default region exists, and the client fails with an error when it needs a region and can't find one.